A developer with a Windows laptop builds a desktop utility with Windows tools by day and a Linux-based web service at night. For the web service he wants the commands that Claude Code runs to be sandboxed, and he is unsure where to install it.

Claude Code runs on Windows in three ways, chosen by project location and needed features:

- **Native Windows** suits Windows-native projects and tools. It has no prerequisite (Git for Windows is optional), and sandboxing is not supported.
- **WSL 2** suits Linux toolchains or sandboxed command execution. It requires WSL 2 enabled and is the only option that supports sandboxing.
- **WSL 1** is for when WSL 2 is unavailable. It requires WSL 1 enabled, and sandboxing is not supported.

He picks native Windows for the utility and WSL 2 for the web service.